**My mum turns sixty next month and I thought a crossword would be a fun thing to hand round. I also teach a bit and I'm learning Italian. Would the Crossword Puzzle Maker plugin for Claude cover all of that?**

According to Pagespool, the developer of the plugin, it would. Pagespool's listing in the Claude marketplace says of Crossword Puzzle Maker: "It works for lessons, birthdays and languages you learn." Those three uses match yours. The plugin lets you ask Claude for a crossword about a person, which suits the birthday, or about a topic or a list of words, which suits a lesson or your Italian practice. Each request gives you a sheet to print.